**Deciding whether pg-aiguide fits your project**

A developer browsing the Claude marketplace for database help can check the pg-aiguide plugin against three questions.

**Does the work involve PostgreSQL?** pg-aiguide is built around Postgres, the common short name for PostgreSQL, which the plugin's name abbreviates further to "pg". It equips an agent with Postgres documentation and Postgres skills. According to its marketplace listing, the plugin helps AI coding tools generate better PostgreSQL code, so a project whose agent writes code for that database matches the use the listing describes.

**Does the agent need to look things up, pick up skills, or both?** With pg-aiguide, an agent can search two sets of documentation, one for Postgres and one for Tiger, and it can learn database skills. The listing sums this up in one line: "Search pg and Tiger docs, learn database skills". A team that wants its agent to consult either documentation set, or to gain database skills, is asking for something the plugin offers.

**Are two tools enough for the job?** The tool list for pg-aiguide is short. It has two entries, `search_docs` and `view_skill`, and these are the names to look for when checking what the plugin provides.

When the answers point toward pg-aiguide, the listing is at claude.com/marketplace/plugins/pg-aiguide, where the "Add to Claude" link opens in a new tab.